**Attach Selection** and **Attach Open File** are two settings of the Claude Code VS Code extension that limit the editor context sent by a connected Claude Code CLI. While connected to VS Code, the CLI sends the editor selection and the active file's path with each prompt. Its transcript displays `⧉ Selected N lines from <file>` whenever a selection is included. To limit what is sent for all files, turn off both settings.